# How to run and monitor background agent sessions in Claude Code

Claude Code's `claude agents` view lists and dispatches background agent sessions. These steps describe its behavior after the changes in versions 2.1.160 to 2.1.163.

**1. Open the view from the directory you want to work in.** Since 2.1.163, a session dispatched from the state-grouped view starts in the directory that the agent view was opened from.

**2. Read progress from the rows.** When work is fanned out, each row shows `done/total` ahead of the detail, and peek shows the longest-running item. Both arrived in 2.1.161.

**3. Find out why a session is waiting.** Ask for JSON output:

```bash
claude agents --json
```

From 2.1.162 the output includes `waitingFor`, which shows what a waiting session is blocked on, for example a permission prompt.

**4. Update Claude Code.** Run:

```bash
claude update
```

As of 2.1.162, the update's verification and the background service startup both wait out endpoint-security scanning of new binaries, where they previously failed after 5 seconds. Version 2.1.163 added that background agent sessions move to the new version in the background, so opening one after an update no longer waits on a cold restart.

**5. Stop or remove a session.** Teardown happens through `claude rm`, through `claude stop`, or when an idle session is reaped. Since 2.1.160, each route sends SIGTERM to running shell subprocesses first and SIGKILL afterward, so cleanup handlers get to run.

If your environment still sets `CLAUDE_CODE_OPUS_4_6_FAST_MODE_OVERRIDE`, note that 2.1.160 removed it and the variable does nothing.